# Checklist: settings to review before turning on Chat and Cowork unified

Chat and Cowork unified is the Claude Enterprise setting for the new unified Claude experience, in which a chat continues in an isolated cloud sandbox whenever a task needs code or files. Anthropic's recommended rollout asks admins to review four groups of settings before switching it on.

- [ ] **Network egress.** Open Organization settings > Capabilities > Code execution and find *Allow network egress*. It sets which internet destinations code in the sandbox can reach. The four choices are off, package managers only, a custom list of domains, and all domains. Enterprise organizations start with it off.
- [ ] **Connectors.** Check the Blocked, Needs approval and per-role policies in Organization settings. Enforcement happens outside the sandbox: Anthropic applies these policies each time a connector is called.
- [ ] **Sharing.** Look at *Share chats* and *Share cloud sessions* together. Once a conversation has used its sandbox, sharing it requires both to be on, and the more restrictive of the two wins.
- [ ] **Computer access.** Decide whether web, mobile and scheduled tasks may use the computer that a member linked through the Claude desktop app.

This review sits in the middle of a longer sequence:

1. Complete your security review.
2. Begin in your sandbox organization, if you have one, or with a pilot group defined by a role.
3. Review the four groups of settings above, then turn the experience on.
4. Watch usage and collect feedback for two to four weeks.
5. Expand in waves.

The experience needs two organization capabilities to be on: Chat, and Cloud code execution and file creation.